Backward compatibility was preserved when the Model Context Protocol (MCP) took up OpenTelemetry trace context propagation in its specification, because the change described a practice already in use instead of designing a new one. Implementations such as the C# SDK were already putting trace context in `_meta`. The documentation-only change is SEP-414, an MCP proposal that was created on 2025-04-25 and holds Final status as a historical record of the accepted design.